A team wants to reuse one generic goal, "fixes the reported bug", for every bug its agent handles on Claude Managed Agents (beta). The wording alone leaves the agent without the report. Normally a rubric-graded goal, or outcome, is sent with no accompanying message, but this case is the exception. Supply the bug report in a `user.message`, follow it with the `user.define_outcome` event, and keep that sequence: message first, outcome second. Both belong together in one `initial_events` array when the session is created.